A router that hands a Claude API conversation from one model to another raises a practical question about the preserved-thinking setting: remove it at the handoff, or leave it? Leaving it works if each model on the route accepts the setting alongside the thinking type in the request, and the `thinking-binding-controls-2026-08-01` beta header is present. Where the receiving model has no preserved thinking, the setting does nothing, yet blocks dropped by the model check (whether that model can read them) continue to show up in the report. The setting is the `thinking.block_binding` object.